`CLAUDE.md` in the GitHub repository anthropics/anthropic-sdk-rust gives human and AI contributors context on how the repository is put together. The repository holds Anthropic's Rust client library for the Claude API, which programs import as `anthropic`. A generator writes most of `CLAUDE.md`. The exception is the part headed "This repository's own rules", where the rules for the crate's hand-written code are kept. A change to any other part of the file belongs in the generator.